`anyOf` and type arrays both make a schema parameter a union type, and structured outputs on Claude 5.5 and earlier models (plus Claude Mythos Preview) allows 16 such parameters in total across all strict schemas in one request. A type array looks like this:

```json
"type": ["string", "null"]
```

Union types are especially expensive because they create exponential compilation cost. Note that the example above is simply a nullable string: each property that allows `null` consumes one of the 16 slots.